A developer building a recipe-testing assistant on Claude Managed Agents (beta) is filling in a spreadsheet that records how long each service keeps data. She runs the agent's sandboxes on her own servers and assumes the conversation history disappears when a sandbox shuts down.

That assumption is wrong. A Managed Agents session is a stateful resource, and its transcript persists until she deletes it. To clear out old test conversations, she has to delete them herself.

Her spreadsheet also has a column for zero data retention (ZDR). Managed Agents is not eligible for ZDR, with a single exception: self-hosted Managed Agents under Legacy ZDR. Self-hosting alone therefore doesn't qualify her product. The exception applies only when the self-hosted deployment is under Legacy ZDR.